**I'm an org admin, so the IP allowlist won't block me when I work from a café, right?**

It will. The IP allowlist (beta) makes no automatic exception for organization admins on Claude Platform or for owners in Claude Enterprise. Anyone connecting from an address outside the listed IP ranges lands on a page titled "Your current network can't access this organization", and that includes you.

There is an optional safeguard against lockout: the organization can give admins (owners, in Claude Enterprise) a way back in. That route is narrow. From an unlisted address it opens the allowlist settings and nothing else, and the rest of the organization stays blocked.